**Diligence items for a tech-enabled target**

When the company being acquired is tech-enabled, the checklist gains a set of technology questions. They concern the stack and its architecture, the amount of technical debt, the cybersecurity posture, data privacy compliance under GDPR, CCPA and SOC2, the product roadmap and R&D spend, and how well the technology scales. This set is the IT / Technology Due Diligence workstream of the dd-checklist skill, part of the private-equity vertical plugin in Anthropic's anthropics/financial-services repository.